**Getting a refused tunnel client admitted**

Room has to be made before a tunnel client that was turned away from a full MCP tunnel in Claude Enterprise stops waiting. Shut down a client that isn't needed, and remain under the tunnel's maximum from then on. A Helm install that must operate right at the limit should have its rollout strategy changed. For Helm installs that can run fewer replicas, reduce the value `gateway.replicaCount` and apply it.